An IT administrator, Grace, deploys a compiled checker at `C:\Tools\guard.exe` to Windows workstations that lack Git Bash. Claude Code should run it before every Bash tool call, and a missing or crashing checker must stop the call.

For a command hook that runs one `.exe`, not a `.cmd` or `.bat` file, she uses exec form: the program goes in `command` and its arguments in `args`. Claude Code then starts it with no shell. This entry sits in her `PreToolUse` hooks:

```json
{
  "matcher": "Bash",
  "hooks": [
    {
      "type": "command",
      "command": "C:\\Tools\\guard.exe",
      "args": [],
      "onFailure": "block"
    }
  ]
}
```

The program takes no arguments, so `args` is empty. She must include `"onFailure": "block"` (Claude Code v2.1.295 or later), because without it the call can go ahead when the program fails, is missing, or times out.